**I want my own evaluator prompt deciding when work is finished, with the evidence check enforced too. Where does that loop live in cwc-long-running-agents?**

In your code. With anthropics/cwc-long-running-agents, the default-FAIL contract (`test-results.json` plus the `verify-gate` hook) enforces evidence, and your `evaluator.md` subagent decides `PASS` or `NEEDS_WORK`. The wiring depends on where you run:

- **Claude Code:** a custom Stop hook runs the evaluator as a fresh `claude` process after each turn and blocks on anything but `PASS`.
- **Headless (`claude -p`):** a wrapper script calls `claude --agent evaluator -p` between builds.
- **Agent SDK:** you make separate generator and evaluator `query()` calls, as shown in the `evaluator_optimizer` notebook in the claude-cookbooks repository.